**How to start a dream with the Python SDK**

A dream in Claude Managed Agents is an asynchronous job that builds a cleaned-up memory store from an existing store and past session transcripts. These steps lead to a first one.

1. Request access. Dreams are in research preview on the Claude API, and the access form is at https://claude.com/form/claude-managed-agents. The feature uses two beta headers, `managed-agents-2026-04-01` and `dreaming-2026-04-21`.
2. Pick the input store. If you have transcripts but no memory store yet, create an empty memory store first and use it as the `memory_store` input.
3. Call the create method. In this Python example, `client` is your SDK client, `store_id` holds the memory store's ID, and `session_a` and `session_b` hold session IDs.

```python
dream = client.beta.dreams.create(
    inputs=[
        {"type": "memory_store", "memory_store_id": store_id},
        {"type": "sessions", "session_ids": [session_a, session_b]},
    ],
    model="claude-opus-5-6",
    instructions="Focus on coding-style preferences; ignore one-off debugging notes.",
)
print(dream.id)  # drm_01...
```

The `instructions` argument is optional and can be left out.

4. Read the response. The call returns the full `dream` resource, whose `type` is `"dream"` and whose ID begins with `drm_`. Its `status` is `"pending"` and `outputs` is an empty array. Four fields are null at this point: `session_id`, `ended_at`, `archived_at` and `error`. The resource also includes `inputs`, `instructions` and `created_at`, and it reports `model` as an object such as `{"id": "claude-opus-5-6"}`. Inside `usage`, the counters `input_tokens`, `output_tokens`, `cache_read_input_tokens` and `cache_creation_input_tokens` all start at 0.